**A user saw "This part of the response was interrupted before it finished." We never wrote that. Where's it from?**

It comes from the Claude API response. On models supporting progress updates (beta), such as Claude Mythos 5.2, a response may stop on `max_tokens`, `model_context_window_exceeded` or `stop_sequence` soon after a tool call or tool result. Its final block can then be a progress update, a `thinking` block, that stands in for the unfinished work.

With thinking `display` set to `"updates"` or `"summarized"`, that block reads exactly `This part of the response was interrupted before it finished.` If your UI prints text-bearing `thinking` blocks, the sentence reaches the screen. Under `"omitted"` the block is empty. When Resumable Messages is turned on, the response has no such block.